Titan MCP, which links Claude to a Titan business email account through the Titan Email plugin, lets Claude read four categories of information. The first is email, where Claude can search, open messages and threads, and browse folders and labels. The other three are the user's calendar availability, tasks and contacts. The plugin's Claude marketplace listing notes that availability depends on the Titan plan, which varies by provider.